**A conversation about fallbacks and thinking blocks**

Two engineers were adding a second model to a support bot on the Claude API. Both models had preserved thinking, which decides whether Claude can use thinking blocks sent back from earlier turns.

"Do I need one transcript per model?" the newer engineer asked.

"No. Change the model ID and send the whole conversation, thinking included. Don't remove the blocks and don't split the history."

"Can I assume a stronger model picks up the earlier reasoning?"

"Look up the pair first. Even a switch to a more capable model can drop the reasoning. Check the thinking setting too, because a thinking type the new model doesn't accept causes a 400 error."

"I wanted a different system prompt for the second model."

"Leave the system prompt, the tools and the earlier messages as they are. Models with preserved thinking run a prefix check on what came before each block, and a request that fails it can get a 400 error. The one exception is a model that doesn't accept system messages, and any switch can land on one."

"Any switch? We choose the model ourselves."

"Not always. A router can choose it, and so can a fallback after a refusal or a server-side fallback. Another provider's model can even take a turn. The handling is the same each time: keep sending the whole conversation."

"So nothing is ever left out?"

"One case differs. A turn that holds a `fallback` block has its own rule about which blocks to omit when it goes back, so that turn needs separate handling in our code."